Priya builds internal tools for a freight company, and several planners question her Slack analysis bot at once. When an answer arrives, her code has to work out which conversation it belongs to.

The Claude Cookbook's Slack data analyst bot (April 8, 2026) settles this by creating one Claude Managed Agents session per Slack thread. It writes the channel and the thread timestamp into the session's `metadata`, so anyone reading the session's event stream knows where to reply. The call is in the beta namespace of the Anthropic Python SDK:

```python
session = client.beta.sessions.create(
    environment_id=ANALYST_ENV_ID,
    agent={"type": "agent", **ANALYST_AGENT},
    resources=resources,
    title="".join(c for c in question if c.isprintable())[:80],
    metadata={"slack_channel": channel, "slack_thread_ts": thread_ts},
)
```

`ANALYST_AGENT` is a dictionary holding the `id` and `version` of an agent created earlier, `ANALYST_ENV_ID` identifies its existing environment, and `resources` lists any uploaded file to mount.